**The "Policy" tab toggle that starts off when HIPAA is enabled**

Under **Organization settings > Plugins & skills** in Claude Enterprise, the "Policy" tab lets an Owner enable a feature that HIPAA-enabled organizations have switched off by default. Turning it on does not bring it under Anthropic's Business Associate Agreement (BAA), and the enabling administrators take responsibility for their workforce meeting applicable legal obligations while using it. That feature is **Skills**.